A Claude deployment on Azure infrastructure in Microsoft Foundry supports fewer features than one on Anthropic infrastructure. For example, it accepts only the basic web tool versions `web_search_20250305` and `web_fetch_20250910`, and it refuses requests for unsupported features with a `400 Bad Request` error. One tool accounts for this difference without being told: it detects that a deployment is hosted on Azure and changes its feature set to match. That tool is Claude Code.